To learn that a long server-side job has ended in Claude Code, watch the transcript for a line like `MCP task <server task id> (<server>/<tool>) completed.` Seeing it is your cue to ask Claude what the job produced. Such a job, which a Model Context Protocol (MCP) server runs on its own, is called an MCP task. In a terminal session, a subagent whose tool call turns into one of these tasks waits for the result of that task.